`index` tells content blocks apart in a Claude Messages API stream, and a web search response can use many values of it. Anthropic's example with Claude Opus 5.6 ran from 0 to 17. Block 0 was text written before the search ("I'll check the current weather in New York City for you."), block 1 was the `server_tool_use` search call, block 2 was the `web_search_tool_result` with the results, and the answer began as text in block 3.